Wei maintains a shared repository and wants contributors to stay on one Opus version without being invited to upgrade at launch. The team uses Claude Code on Amazon Bedrock.

At startup, Claude Code can prompt a user to update a pin (a fixed model ID, set with a variable such as `ANTHROPIC_DEFAULT_OPUS_MODEL`) when a newer version is available. Three kinds of pin are neither checked nor prompted for:

- A pin in the `env` block of managed settings.
- On v2.1.354 or later, a pin in the `env` block of project settings, local settings, or settings passed with `--settings`.
- A pin pointing to an application inference profile ARN, because the administrator manages it.

Wei can put the pin in the `env` block of project settings, provided contributors run v2.1.354 or later. The managed settings and ARN exemptions carry no such version condition.